**Why skills inside the plugins folder don't load while Claude edits there**

When Claude reads or edits files inside `~/.claude/plugins`, any `.claude/skills` folder found in that location stays unloaded. A user who sees this in Claude Code is seeing a deliberate change from November 9, 2026. Claude Code 2.1.321 made that change to the behavior called nested skill loading, and it named `~/.claude/plugins` as the affected location.